Setting up client-side direct execution of programmatic tool calling takes two ingredients: a code execution tool that you give to Claude, and a description of the functions available in that environment. Whenever Claude calls the tool with code, your application runs the code locally, in the place where those functions are defined. Two risks come with this design. The code is untrusted and no sandbox contains it, and tool calls can be vectors for code injection.